**"Callback succeeds but app still has no token"**

"Callback succeeds but app still has no token" is a Zoom OAuth failure described in the Team Chat API troubleshooting guide of the partner-built Zoom plugin, in Anthropic's knowledge-work-plugins repository. The guide lists three things to verify. The callback route must actually exchange the `code` value server-side. The `state` value must be validated and not expired. The token must be persisted where the UI expects it, such as a session, a database, or local storage for a demo.